**What to show users when a refusal carries no reason**

An application built on the Claude API needs its own wording ready for declined requests, because some refusals arrive without a stated reason. The dependable test is whether `stop_reason` equals `refusal`, and the code can show its own message from that branch. Retrying in the hope of getting a reason doesn't help, since the missing values stay missing. This case arises when a refusal matches none of the named refusal categories, and it shows up as `null` in both `category` and `explanation`.